**Recovering a dropped Zoom media stream: how many tries, how long to wait**

When a Zoom RTMS (Real-Time Media Streams) bot loses its WebSocket in the middle of a stream, it retries with exponential backoff. Critical meetings and unstable networks justify more retries than the default of 3, whereas cost-sensitive batch jobs can use fewer. The first wait, 2 seconds by default, should be longer for international connections and shorter on a local network. This advice comes from the RTMS bot example in the partner-built Zoom plugin for Claude, where the two settings are named `reconnect_max_attempts` and `reconnect_base_delay_ms`.

```javascript
reconnect_max_attempts:
    parseInt(process.env.RTMS_RECONNECT_MAX_ATTEMPTS) || 3,
reconnect_base_delay_ms:
    parseInt(process.env.RTMS_RECONNECT_BASE_DELAY_MS) || 2000,
```